**How big is the surface of the Claude Enterprise Spend Limits API? I'm estimating a wrapper and mostly care about viewing and overriding a person's cap.**

It is small: eight endpoints split across two resources, spend limits and spend limit increase requests. The part you care about is the spend limits resource, which has four of them:

```
GET    /v1/organizations/spend_limits/effective
GET    /v1/organizations/spend_limits/{spend_limit_id}
POST   /v1/organizations/spend_limits
DELETE /v1/organizations/spend_limits/{spend_limit_id}
```

Together they let you read each member's effective spend limit (the one that actually applies to that person) and period-to-date spend, and set or clear a per-user override. The remaining four endpoints handle members' requests for a higher limit. All eight require an Enterprise Admin API key and are available to Claude Enterprise organizations only.